The founder of a meal-planning app has an idea on a sticky note: let households share one grocery list. His two developers want something more complete before they start, including who the feature serves, what matters most, and how anyone will know it worked.

The Product Management plugin for Claude, available in the claude.com marketplace, has a command for this step:

```
/write-spec
```

It generates a structured PRD, or product requirements document, from either a problem statement or a feature idea, so the founder's one-line idea is a valid starting point. According to the plugin's listing, the result comes complete with user stories, requirements prioritization, and success metrics. Those three parts line up with the developers' questions about the users, the order of importance, and the measure of success.